A paraplanner suspects that only some of her firm's tools are hooked up and worries that a client review will stall on the missing ones. At the start of a review, the portfolio-rebalance-review skill in Anthropic's Claude for Financial Advisors plugin tells Claude to name the systems it will pull from and the relevant ones that aren't connected. "Not connected" means systems Claude looked for and found no tools for, never the ones the advisor says aren't connected. Claude adds a one-line offer to connect one. That offer never blocks the work: Claude makes it and carries on with the best pass the connected systems allow. If the advisor has already said they don't have a given provider, the skill tells Claude not to raise it again.